**Q: Just checking before I set this up: with Windsor.ai for Social Media, LinkedIn and Threads posting covers text and images, and Threads also does replies. Is that accurate?**

That's accurate, with two additions on the LinkedIn side. On LinkedIn Pages, the Windsor.ai for Social Media connector in the Claude marketplace publishes text, link and image posts, and it can upload images. On Threads, it publishes text and image posts and replies. Link posts and image uploads are therefore listed for LinkedIn Pages, while replies are listed for Threads. Video posts don't appear in either platform's list of changes. According to the listing, Claude asks you to confirm each change before it runs.